A mistyped project ID, `claude.googleapis.com` not enabled on the Google Cloud project, or an account lacking the `roles/claude.user` role on that project are the items to rule out for one failure in Claude Desktop on 3P. They apply to deployments on Claude Models on Google Cloud (Anthropic managed), where Anthropic runs the Claude API and Google Cloud handles billing. The status code that sends an administrator to these three checks is HTTP 403.